The inventory-planner skill in Anthropic's Small Business plugin puts limits on the seasonal factor, the multiplier computed from last year's sales to adjust an order for the season. Claude is told to show any factor above 3x or below 0.3x to the owner rather than apply it silently. According to the skill, factors that extreme usually mean a promotion, a stockout or a one-time event in last year's data rather than a real season.